The `type: "dream"` resource that comes back from a create call in Claude Managed Agents describes a job that has not yet produced anything. Dreams, a research preview on the Claude API, reorganize an agent's memory store asynchronously, so the response has an ID starting with `drm_` and `status: "pending"`. Its `outputs` is `[]`, while `session_id`, `ended_at`, `archived_at` and `error` are null. An excerpt:

```json
{
  "type": "dream",
  "id": "drm_01AbCDefGhIjKlMnOpQrStUv",
  "status": "pending",
  "outputs": [],
  "session_id": null,
  "ended_at": null,
  "archived_at": null,
  "error": null
}
```